**Q: Config A beat config B by 2 points on a single run of my eval. Can I call A the winner?**

Not from one run, which gives a point estimate with no error bar. The audit checklist in Anthropic's eval-audit-and-sweep skill says a harness should support running the same task set several times (three or more is common) and reporting the spread, because differences smaller than the run-to-run spread are not meaningful. Its rough heuristic is that a pass-rate difference needs to be several multiples of the run-to-run standard deviation before it is worth acting on. If you care about 2-point differences and the eval's noise floor is 5 points, the checklist has Claude say so before any sweep across configurations.